**The connector-directory checklist in `build-mcp-app`**

The `mcp-server-dev` plugin, in the GitHub repository anthropics/claude-plugins-official, is a set of skills for designing and building MCP servers that work with Claude. One of those skills, `build-mcp-app`, adds interactive UI widgets such as forms, pickers and confirm dialogs, rendered inline in chat. Among its reference files is `directory-checklist.md`, a pre-flight checklist to run before submitting a remote MCP app to the Claude connector directory. The file says of its contents: "Each item is a hard review criterion."

Eight areas make up the checklist: auth, tool annotations, tool names, widget layout, theming, external links, helper tools and screenshots. They range from how the server authenticates users, through how its tools are described and how its widgets look, to the images that accompany the submission.

The first and last areas show that range. On auth, the checklist accepts two options: OAuth, through either the DCR or the CIMD flow, or `none`, meaning an authless server. A static bearer token is not a third option. The checklist limits such tokens to private deployments and states that they block a directory listing.

The screenshot item concerns the submission materials and not the running app. A developer supplies 3–5 screenshots in PNG format, each at least 1000px wide. Every image is cropped so that it shows the app's response only, and no prompt text may appear in the frame.